The Bubble Letter Generator plugin for Claude delivers its bubble letters in three output formats. The first is a PDF, which is intended for printing. The second is a picture, which shows a single sign. The third is an SVG file, which is intended for cutting machines. All three formats are named in the plugin's listing in the Claude marketplace.